Family-history researchers hand an agent a surname and wait. The site's TypeScript backend retries only inside a `catch` block. Sometimes its `for await` loop simply finishes, no exception is raised, and a half-built family tree gets emailed as final.

A loop that finishes has not necessarily seen the end of the turn. The Claude Managed Agents server can end a quiet event stream with no error. Only two events are terminal: `session.status_terminated`, and `session.status_idle` with `event.stop_reason.type !== 'requires_action'`.

The backend should track whether one of those was reached. Whenever the stream throws or ends earlier, it reruns the lossless reconnect procedure: open `client.beta.sessions.events.stream(session.id)`, read the history from `client.beta.sessions.events.list(session.id)` while skipping events without `processed_at`, then tail the live stream and dedupe on event ID. Re-opening the stream alone is not enough, because it has no replay and starts from "now".